**I only removed an image. How can that affect Claude's thinking blocks?**

*My assumption was that screenshots and thinking are independent parts of a computer use transcript.*

On a model with preserved thinking they aren't. Removing a screenshot invalidates every thinking block that comes after it and is already in the history. If a request still includes those blocks, the Claude API can answer with a 400 error.

On-demand compaction (beta) is the preferred way to shorten the history on these models. When you can't use it and have to prune, remove several screenshots at a time and drop the invalid thinking blocks as well. Claude then continues the task without that reasoning, which can cost more output tokens.